**Q: Our support bot on Claude has a ticket classifier that nobody has ever measured. What do I type to get help scoring it?**

Run `/claude-api build-eval`, the command in the `claude-api` skill for building an eval (a repeatable test of output quality) for a Claude-powered application. Since you already know the target, put it after the command:

```
/claude-api build-eval the ticket classifier
```

The argument is treated as your answer to the workflow's first question, which is what you want to measure. Claude confirms it with you instead of asking from scratch and then continues the interview. If you leave the argument off, the interview opens by asking which use case or feature you need a number for first.